A support lead named Dana asks the assistant in her team's Slack channel to recap everything said last month in #product-feedback. It turns up a few relevant messages but not the complete run of the conversation, and she wonders whether something is broken.

Nothing is. Claude Tag, Claude working in a Slack workspace, reaches other public channels by searching only. During a task it can find messages by keyword, the same way a person searches Slack, but it can't read a channel's full history unless it has been added to that channel.

Dana has two options. She can give Claude specific terms to search for, such as a feature name. For the whole history, she can add Claude to #product-feedback by running this in that channel's message box:

```text
/invite @Claude
```

Slack rejects `/invite` when it is sent from inside a thread.